**Q: Checking my understanding of the Zoom plugin's RTMS bot: a clean interrupt exits 0 and a startup failure exits 1?**

That's correct. In the complete RTMS (Real-Time Media Streams) bot example from the Zoom plugin in Anthropic's knowledge-work-plugins repository, a `SIGINT` signal makes the bot call `rtms.cleanup()`, which closes its signaling and media WebSockets, and then `process.exit(0)`. Here `rtms` is the bot's `ResilientRTMSConnection` instance. An error during setup lands in the `catch` block of `main()`, which logs an ABORT message and exits with code 1.

```javascript
    process.on('SIGINT', () => {
        console.log('[RTMS] Shutting down...');
        rtms.cleanup();
        process.exit(0);
    });
    
} catch (error) {
    console.error('[RTMS] ABORT:', error.message);
    process.exit(1);
}
```